**Zoom Meeting SDK, Windows: any way to see which caption features are on?**

`IClosedCaptionController`, the SDK's interface for captions and live transcription, has seven availability checks. The Windows example in the Zoom plugin (part of Anthropic's `knowledge-work-plugins` repository) prints all of them in a function named `checkTranscriptionFeatures()`, which returns early if the controller pointer is null. The calls, with the label the example prints for each, are:

- `IsCaptionsEnabled()`: "Captions enabled"
- `IsLiveTranscriptionFeatureEnabled()`: "Live transcription feature"
- `IsMeetingManualCaptionEnabled()`: "Manual caption enabled"
- `IsMultiLanguageTranscriptionEnabled()`: "Multi-language transcription"
- `IsReceiveSpokenLanguageContentEnabled()`: "Receive spoken language"
- `IsRequestToStartLiveTranscriptionEnabled()`: "Request to start enabled"
- `IsTextLiveTranslationEnabled()`: "Text translation enabled"

Each one is called on the controller with no arguments, as in `g_captionController->IsCaptionsEnabled()`, where `g_captionController` is the `IClosedCaptionController*`.